Two scope forms identify a gateway's own API when the gateway accepts access tokens: a URI, as in `api://example.com/.default`, or the client ID of the Entra app listed on the organization's Connection page, as in `<client ID>/.default`. Whichever token type the gateway takes, its issuer has to be `https://login.microsoftonline.com/<tenant ID>/v2.0`. These values are required for Microsoft sign-in, the commercial-cloud-only option through which Claude for Microsoft 365 connects using the Office work account.